Someone maintaining a knitting-pattern helper fixes a single typo in the stitch glossary, near the top of the prompt. Afterwards none of the previously saved portions of the prompt match, not even the pattern library further down, which nobody touched.

This follows from the one invariant of prompt caching in the Claude API: it is a prefix match on exact bytes. A breakpoint is a block marked with `cache_control`, and its cache key is derived from the whole rendered prompt up to that point, not from the marked block alone. One byte that differs at position N invalidates every breakpoint at position N or later.

The pattern library's breakpoint lies after the typo, so its key changed too. A breakpoint placed before the glossary would have been unaffected. Prompt-building code should be designed around this rule, with stable content physically ahead of anything volatile.